**Saving flagged messages with a service instead of a sign-in**

Flagged messages expire, so a team may want a service to fetch them whenever Anthropic sends a Safety Case. CLI sign-in is meant for your own computer; a workload on Claude Platform gets its token for the beta Safety Cases API another way. In the Claude Console, set up a rule that matches exactly one workload identity, carries the `flagged_messages:read` scope, and uses a service account with the admin role. That rule is a federation rule, and the mechanism is Workload Identity Federation.